# Choosing form mode or URL mode for an MCP elicitation

Elicitation lets a Model Context Protocol (MCP) server ask the user for input through the client. Under the 2026-07-28 specification, the choice of mode depends on what is being asked for. Whatever a user enters in form mode (`"form"`) travels in-band and is visible to the client. URL mode (`"url"`) sends the user to an external URL, and nothing except the URL is exposed to the client.

**Is the value a password, API key, access token or payment credential?** Use URL mode. Servers MUST NOT request such information with form mode and MUST use URL mode for these interactions, since the data must not pass through the MCP client. The test for "sensitive information" is whether the value is a secret or credential that grants access or authorizes a transaction.

**Is it a name, email address, username or similar contact or profile detail?** Form mode is not categorically prohibited for these. The server decides whether to ask this way, and the request remains subject to the user's ability to review and decline.

**Is approval the only thing needed?** Send a form mode request whose `requestedSchema` (the JSON Schema for the expected response) has no properties:

```json
{
  "method": "elicitation/create",
  "params": {
    "mode": "form",
    "message": "Approve renaming the project?",
    "requestedSchema": {
      "type": "object",
      "properties": {}
    }
  }
}
```

When the user accepts, the response content is empty:

```json
{
  "action": "accept",
  "content": {}
}
```